**Who can unblock the default model in Claude Code**

Editing your personal settings files won't help if Claude Code refuses to start because managed settings block the default model. A user's files have no power to widen the model lists an organization manages, so the step for a non-administrator is to send the error message to the administrator. The administrator has two remedies. One is to permit a model that users are able to run by adding it to `availableModels`. The other is to narrow whichever `deniedModels` entries block all the fallbacks.